Handover notes at a camper van rental company are written by a Claude agent that reads booking records, including driver's license and card numbers. It never takes or sends money, so the developer skipped Anthropic's system prompt block named "Payments, account numbers, and financial records".

Anthropic recommends the block even for agents that handle no payments, because its first three sentences apply to any agent working with customer records:

```text
Do not copy full account numbers, full card numbers or full government ID numbers into files, messages or notes unless the task needs them in full. Check who will read the result before you include any of these. Use the last four digits where a reference is enough.
```

A note for the morning shift can then identify a card by its last four digits, while a task that needs the full number may still use it. The developer should copy the block word for word and test it on real bookings. It is guidance for Claude, with no enforcement behind it.